**Is the fallback credit model list the same everywhere on Bedrock?**

*I assumed Bedrock is Bedrock, so anything supported on one variant is supported on bedrock-runtime too.*

The lists are separate, and no model appears on both. Fallback credit is a Messages API beta that lowers the cost of retrying a refused request on another Claude model, and its support breaks down this way:

| Platform | Models (beta) |
| --- | --- |
| Amazon Bedrock | Claude Fable 5.1, Claude Mythos 5.1, Claude Fable 5, Claude Opus 5.5, Claude Opus 5, Claude Sonnet 5.5 |
| Amazon Bedrock (bedrock-runtime) | Claude Fable 5.2, Claude Opus 5.6, Claude Sonnet 5.6 |

So for Claude Opus 5.6, fallback credit is listed under bedrock-runtime, while Claude Opus 5.5 is listed under Amazon Bedrock.